**Existing Cloud KMS key, want it for Claude CMEK. Minimum changes?**

Two: a label and an access grant. For customer-managed encryption keys (CMEK), the key needs the label `anthropic-org-<ORGANIZATION_UUID>` with the value `true`, where `<ORGANIZATION_UUID>` is your Anthropic organization ID in lowercase, without the `org_` prefix. Verification fails when that label is missing or isn't `true`.

With the label in place, skip key creation and go straight to granting access. Give Anthropic's service account the roles `roles/cloudkms.cryptoKeyEncrypterDecrypter` and `roles/cloudkms.viewer` on the key itself, not on the key ring or project:

```text
anthropic-cmek-client-us@gcp-anthropic-cmek-clients.iam.gserviceaccount.com
```

Trust only this address, never one that arrives by email or chat.